An invoicing assistant has a calculator function available to Claude. A user asks for a sum, and the app displays no total because it treats the first reply as the final answer.

The Claude Messages API marks this situation with `stop_reason: "tool_use"`. The `stop_reason` field explains why generation stopped, and this value means Claude is calling a tool. The application runs the tool and returns the result. For a `tool_use` block with the `id` `toolu_123`, the result goes in a user message, shown here in Python:

```python
{
    "role": "user",
    "content": [
        {"type": "tool_result", "tool_use_id": "toolu_123", "content": "6912"}
    ],
}
```

If the response includes a server tool call that is still missing its result block, that call completes in a later response. Requests that enable Resumable Messages (beta), where one turn can span several requests, follow that feature's steps for `tool_use` instead.